One follow-up call is hard-coded in a bakery franchise's manual generator, which talks to the Claude API without SDK helpers. Mid-sized operations manuals finish, but the largest ones are still cut off after that second call.

Resumable Messages (beta, header `resumption-2026-10-08`) call for a loop, because a resuming request can pause as well. After a first response pauses with a resumption token:

1. Send the same request again, with the complete blocks in an assistant message and the token in the `resumption` field.
2. If the turn pauses once more, add the newly completed blocks and send the new token.
3. Stop when `stop_reason` is `end_turn`, which means that the turn is finished.

A turn can need several resuming requests when its output is large compared to `max_tokens` or the server timeout. A token is not guaranteed, so the loop also needs an exit for a response without one.